An empty list and an error look equally unhelpful to the developer of a music-lesson scheduler, whose health check marks both as "activity reporting is down." The product runs on Claude Platform on AWS, and the two responses mean opposite things.

When a signed `GET` to `/v1/compliance/activities` (the Activity Feed) returns a list, the Compliance API is on, even if the list has no entries. Events such as Access Transparency's `anthropic_access` records can take up to 2 business days to appear.

A 400 error with the following message means that the Compliance API is off:

```text
Compliance API is not enabled for this organization
```

The fix is to turn on the **Compliance API** toggle in the Claude Console, wait about 1 minute, and send the Activity Feed request again. The health check should pass on any list and report the API as off on that error.